**Q: We have several workspaces in our Anthropic organization, and I'm writing an admin tool in Rust. How do I see one workspace's rate limits and change one of them?**

Use `client.beta().organization().workspaces().rate_limits()` in the Anthropic Rust SDK. It sits in the beta namespace and has two methods.

To see the limits, call `list(RateLimitListParams)`. It sends `GET /v1/organizations/workspaces/{workspace_id}/rate_limits`, and awaiting it gives you a `Page<BetaWorkspaceRateLimit>`.

To change one, call `update(RateLimitUpdateParams)`. That method sends `POST /v1/organizations/workspaces/{workspace_id}/rate_limits/{rate_limit_id}` and returns a single `BetaWorkspaceRateLimit`. The update path names both the workspace and the individual rate limit, whereas the list path names only the workspace. `list` and `update` are the only methods on this resource.